cosign 3 or later is the tool for checking the signatures on a Claude Enterprise MCP tunnel release. Anthropic's release workflow signs the Helm chart, `tunnel-gateway`, and `tunnel-client`, but Helm, Argo CD, and Docker ignore those signatures. Run the check yourself before each install and each upgrade. It applies to the published artifacts only, since an image that you build, such as one with a forward proxy's CA added, has no signature from Anthropic.